**Q: Who can revoke a setup token for an MCP tunnel in Claude Enterprise? And does that undo whatever the token did?**

An Owner (Owner or Primary Owner) revokes it in claude.ai, under **Setup tokens** on the tunnel's page. Revocation does not undo earlier changes: a certificate authority (CA) that the token added stays on the tunnel after the token is revoked.

That's why the job has a second half. Print the CA fingerprints of the tunnel's installs, then ask the Owner to compare them with the list under **Certificates** on the same tunnel page. Go through the revoke-and-compare steps once for each setup token. If the token was already revoked, skip only the revocation and still do the comparison.